**`build-report.mjs` and `build-report-lite.mjs`: which one runs**

`shared/evals/report/build-report.mjs` is the full viewer, the preferred HTML report builder in the claude-api skill's eval hill-climbing workflow (`/claude-api hillclimb`). It is used whenever it is on disk. When it is absent, `shared/evals/report/build-report-lite.mjs`, the lite builder, takes its place. Both paths are relative to the skill's base directory, and both scripts run under `node` or `bun`.

```
node shared/evals/report/build-report.mjs .claude/hillclimb/<flow>/
```